**`tool_use` blocks in a paused turn**

A `tool_use` block holds a tool call from Claude. When Resumable Messages, the beta Claude API feature for continuing a turn with a resumption token, pauses a turn whose `content` includes a complete `tool_use` block, the application sends that block back without a `tool_result`. The block goes into the `assistant` message at the end of `messages`, with the other complete blocks, and the token goes in `resumption.token`.